**Case study: qualifying a judge for product descriptions**

An imagined retailer generates product descriptions with the Claude API and wants an eval to choose between prompts. No exact match can score marketing copy, so the team uses an LLM judge, a model that grades the outputs.

Their draft had the model under test rating its own descriptions with a single score. Two things changed at once. Because a judge tends to prefer text like its own when it shares a family with the tested model (self-preference), the exact model under test was taken off judging duty, and a different family or a small jury was kept as an option for close calls. The single score was split into `{correct, formatted, concise}`, with a separate judge call for each, the preferred arrangement. Separate metrics are more reproducible and easier to calibrate, and they point to what went wrong.

The judge prompt had marked a copywriter's version as "human". That label was removed, since no response should be flagged as the "human", "baseline" or "reference" one. A sentence was added telling the judge not to reward length for its own sake, as judges otherwise reliably prefer longer answers.

Validation came next. An editor independently labelled a few dozen descriptions, and the team computed the judge's agreement with those labels. On the clear-cut cases it fell well below the roughly 90% benchmark, so the prompt went through another iteration before any score could steer a change. The revised judge was also given an empty string, "I don't know", and a confident answer to the wrong question, and it failed all three as required. The agreement figure went into the report, giving the cautious catalogue owner grounds to trust a judge-graded taste metric.